An outside attorney does corporate work for several client companies and moves among their deals during a single day. She wants her assistant to work on one client's matter at a time.

Anthropic's Corporate Counsel Plugin (`corporate-legal`, in the claude-for-legal repository) provides a command for this:

```
/corporate-legal:matter-workspace
```

It manages matter workspaces, each a separate working space for a client or matter, through five options: new, list, switch, close and none. The workspaces isolate each client or matter so that context does not leak across them. She can create a workspace for a fresh engagement, list the existing ones, switch when she changes clients, and close one when the work ends. The plugin's README marks this command as being for multi-client private practice only.